Anthropic may refuse a Claude Tag request through a self-hosted Agent Proxy when it depends on a saved secret, a header value set in a rule, an OAuth sign-in token, or a token made from a saved private key or service account key. Meanwhile, secret references to the proxy's secrets file keep working, and the Anthropic API tokens held for runners and sessions keep arriving. This pattern is what you get after setting the proxy to refuse secrets from your organization's settings. The default is to accept them.